**We care about hERG and CYP liabilities. Does Inductive Bio model those, and are the models generic or adapted to our chemistry?**

Inductive Bio says its full suite covers both. On its Claude marketplace listing, the company states that the suite spans all tiers of ADMET (absorption, distribution, metabolism, excretion, and toxicity) assays, including microsomal stability, efflux, CYP inhibition, brain penetration, hERG inhibition, and more. It also says the models are fine-tuned to each customer's chemical space to advance predictive performance. Those endpoints belong to the full suite, which you access by contacting Inductive Bio at https://www.inductive.bio/book-a-demo. The MCP server in the Claude marketplace offers the LogD (lipophilicity) and pKa (acid/base ionization) models.